**So here's my situation: Claude ended its turn, my async tool is still going, and the user types something new. Do I hold their message until the job's done?**

There's no need to. With async tools on the Claude API, what you send depends on whether a result is ready at that moment.

If nothing is ready, send the user's message as usual. The call stays running, and you deliver its result later.

If a result is ready, send both in one `user` message: the `tool_result` block with the earlier call's `tool_use_id` first, then the user's text.

Claude Haiku 5.5 is the exception to the second case. On that model, send the ready result in its own request and send the user's text after Claude's response.